# Turning off thinking for think-by-default models in Claude Code

A Claude Code user on the Claude API who wants a model that thinks by default to stop thinking has had working switches since June 6, 2026, the date of version 2.1.166. The change covered the Claude API only, and third-party providers behaved as before. Any of three controls does the job: the per-model thinking toggle, the `--thinking disabled` flag, or this environment variable:

```
MAX_THINKING_TOKENS=0
```